`client.beta.organization.webhooks.regenerateSigningSecret` is a beta method in the Anthropic TypeScript SDK that regenerates the signing secret of an organization webhook endpoint. It takes `webhookEndpointID` and then an object of request parameters. The underlying request is POST /v1/organizations/webhooks/{webhook_endpoint_id}/regenerate_signing_secret, and the method returns a `BetaOrganizationWebhookEndpointSigningSecret`. The example treats `client` as an SDK client.

```ts
const secret = await client.beta.organization.webhooks.regenerateSigningSecret(
  webhookEndpointID,
  { ...params },
);
// BetaOrganizationWebhookEndpointSigningSecret
```